A customer service lead limits a data join to the weeks that all her exports share, then fears an old but unshipped order will vanish. In the Claude for Manufacturing plugin's `data-consolidate` skill, narrowing to that date overlap treats tabs differently. Activity tabs (`production_output`, `downtime_events`, `inspection_results`, `plan`, `operation_actuals`) are scoped to the overlap, and a row outside it is Class 7, the label for out-of-window rows. Open commitments, meaning open `sales_orders` lines and open `production_work_orders`, are kept by status whatever their dates, staying in scope until they close. A sales order line with only a promised date is never out of window for lacking an order date. Closed commitments, like a shipped sales order, count as activity, scoped by their own close or ship date.